An analyst at a shipping broker counts two attachments for a set of Claude's access and reports that it reaches two Slack channels. A colleague points out that it is in use in far more.

In the Claude Tag API (beta, Claude Enterprise organizations only), a Bundle is a named set of access, and each attachment is a target with a `btgt_` ID. A target's type is either `slack_channel`, with a `slack_channel_id` (`slch_...`), or `slack_workspace`, with a `slack_workspace_id` (`slws_...`):

```json
{
  "type": "slack_workspace",
  "id": "btgt_011CZkZuMc3dVk7xQpGw9StZ1CZkZxRe6gTk9uNyVs4adJ",
  "slack_workspace_id": "slws_011CZkZnWa7xPc3uJfZe5LgT",
  "created_at": "2026-09-12T08:17:02Z"
}
```

A workspace target like this one also covers the workspace's channels, so the report must expand it rather than count it as one channel. The report should also say that targets don't show all of Claude's access.